**An extra `offline_access` scope in a Claude Code MCP sign-in**

*I pinned three scopes for an MCP server, yet the request also included `offline_access`. I never typed that. Bug?*

That's intended behavior. When an MCP server's authorization server lists `offline_access` among its `scopes_supported`, Claude Code adds it to the end of the scopes you pinned in `oauth.scopes`. Its purpose is token refresh: with that scope, Claude Code can renew the access token without sending you through another browser sign-in.

With `"scopes": "channels:read chat:write search:read"` configured, for instance, the request carries those three scopes plus `offline_access`, provided the authorization server advertises it.